Token usage from Claude Meetings can land in three places in the Claude API's beta Get Token Usage By Dimension report (`GET /v1/organizations/analytics/usage`). When Claude uses a member's connectors in a meeting, for example, the usage counts as the member's own. Part of the work run for the organization is filed under `claude_code`, and that includes work predating the point when the organization's reports started showing a Meetings value. The product value for work Claude Meetings runs on behalf of the organization, not a user account, is `claude_meetings`.